Mateo agreed to try the upcoming beta of a plugin that his own Claude Code plugin depends on. The maintainer released `2.0.0-beta.1`, Mateo set his required range to `^2.0`, and the beta still doesn't count as a match.

This is how version constraints on Claude Code plugin dependencies behave. A constraint is the semantic-version range in an entry's `version` field, and a range doesn't match pre-release versions such as `2.0.0-beta.1` unless the author opts in. Opting in means adding a pre-release suffix to the range, as in `^2.0.0-0`. Mateo edits the entry in the `dependencies` array of `.claude-plugin/plugin.json`:

```json
{ "name": "db-migrate", "version": "^2.0.0-0" }
```

Authors who want their users to stay off pre-release builds simply leave the suffix out.